**`entryId` and `apiKey` in Zoom Contact Center**

`entryId` and `apiKey` are the two credentials that the Zoom plugin's Contact Center runbook, in Anthropic's knowledge-work-plugins repository, tells developers to confirm. Each covers different scenarios:

- `entryId` is required for the chat, video and ZVA channels.
- `apiKey` is required for scheduled callback and for campaign/web-tag scenarios.

The runbook adds one more check that applies only when building a Contact Center app in the Zoom client: validate the app credentials and the OAuth setup in Marketplace.